SERP feature ownership, as the `/seo-audit` skill in Anthropic's marketing plugin uses the term, means which competitor appears in featured snippets, People Also Ask, image packs or knowledge panels. SERP stands for search engine results page. It is one of the dimensions the skill compares for each competitor, alongside keyword overlap, keyword gaps, domain authority signals, content depth, backlink profile observations and technical advantages.